Used-car shoppers ask a valuation assistant what similar vehicles are selling for right now. The C# backend has two builds: one calls the Claude API directly on a model newer than Claude 4.6, and the other goes through Vertex.

Web search supplies the current information, and the C# SDK class to use depends on model and platform. `WebSearchTool20260318` is the variant with dynamic filtering, meant for Claude 4.6 and later models, Fable and Mythos included. `WebSearchTool20250305()` is the choice for older models, for Vertex, and for Foundry deployments hosted on Azure. The two builds therefore differ:

```csharp
// Direct Claude API, Claude 4.6 or later
Tools = [new ToolUnion(new WebSearchTool20260318())],

// Vertex, Azure-hosted Foundry, or an older model
Tools = [new ToolUnion(new WebSearchTool20250305())],
```

Web search is non-beta, so the types come from `Anthropic.Models.Messages` and requests go through `client.Messages.*`.